Verifying ahead of time how a Model Context Protocol (MCP) server will behave is impossible short of auditing and building each release on your own. MCP itself offers no guarantee that a server matches its claims or sticks to its promises. What you can learn is the identity of the party you are relying on, from signatures, an SBOM (software bill of materials), a curated listing or a repository you can read. These are called provenance signals, and none of them shows that the trust is deserved.